**I've used Claude's desktop app at a private company. Am I right that Claude for Government Desktop is basically that same app, just delivered differently?**

Yes, that matches how Anthropic described it. In its July 7, 2026 changelog entry announcing the public beta of Claude Code and Claude Cowork for public sector teams, Anthropic said that Claude for Government Desktop is built on the same application its commercial customers use. The government offering is delivered through a FedRAMP High authorized environment. Those are the two points Anthropic paired together: a foundation shared with the commercial application, and delivery by way of an environment that holds FedRAMP High authorization.